Switching an application from a standard-resolution-tier Claude model to a high-resolution-tier one changes the image limits from 1568 (edge) and 1568 (visual tokens) to 2576 and 4784. Python code that normalizes Claude's pixel coordinates has to follow, or its output drifts silently. In the `to_relative_coordinates` helper, whose defaults are the standard-tier pair, pass the larger values through `max_edge` and `max_tokens`.

```python
import math


def count_image_tokens(width: int, height: int) -> int:
    return math.ceil(width / 28) * math.ceil(height / 28)


def resized_size(
    width: int,
    height: int,
    max_edge: int = 1568,
    max_tokens: int = 1568,
) -> tuple[int, int]:
    def fits(w: int, h: int) -> bool:
        return (
            math.ceil(w / 28) * 28 <= max_edge
            and math.ceil(h / 28) * 28 <= max_edge
            and count_image_tokens(w, h) <= max_tokens
        )

    if fits(width, height):
        return (width, height)
    if height > width:
        resized_h, resized_w = resized_size(height, width, max_edge, max_tokens)
        return (resized_w, resized_h)

    aspect_ratio = width / height
    lo, hi = 1, width
    while lo + 1 < hi:
        mid = (lo + hi) // 2
        if fits(mid, max(round(mid / aspect_ratio), 1)):
            lo = mid
        else:
            hi = mid
    return (lo, max(round(lo / aspect_ratio), 1))


def to_relative_coordinates(
    x, y, original_width, original_height, max_edge=1568, max_tokens=1568
):
    resized_w, resized_h = resized_size(
        original_width, original_height, max_edge, max_tokens
    )
    return (x / resized_w, y / resized_h)


# Standard-resolution-tier model: defaults apply
to_relative_coordinates(462, 653.5, 1075, 1520)

# High-resolution-tier model: override both limits
to_relative_coordinates(462, 653.5, 1075, 1520, max_edge=2576, max_tokens=4784)
```